Files API setup on a self-hosted Claude Managed Agents server is what makes file uploads possible; before it, you can't upload. On Kubernetes there is a further step, turning on copying, without which sandboxes don't get files. Two limits remain no matter what is set up: clients can't download uploads, and workers that you start yourself don't get files.